AWS Data Analytics, a plugin in the Claude marketplace, includes data ingestion among the things it covers. Its listing groups five systems under the heading of JDBC (Java Database Connectivity) databases: Oracle, SQL Server, PostgreSQL, MySQL, and RDS. Outside that group, the listing names four more systems from which data can be ingested, namely Amazon Redshift, Snowflake, BigQuery, and DynamoDB.